**Rendering remote participants who have their video on**

When other people appear in a Zoom Video SDK session, a custom web UI has to draw them itself. The example in the custom video guide of the partner-built Zoom plugin for Claude skips anyone whose `bVideoOn` flag is not true and gives each remaining user a container rendered at 640 by 360, quality 2 on the 1 to 4 scale:

```javascript
client.on('user-added', (payload) => {
  payload.forEach(async (user) => {
    if (user.bVideoOn) {
      const container = createVideoContainer(user.userId);
      await stream.renderVideo(container, user.userId, 640, 360, 0, 0, 2);
    }
  });
});
```

The trigger for all of this is the client's `user-added` event, whose payload holds the users to check.